`autoUpdate` is a field on a managed `extraKnownMarketplaces` entry that decides plugin auto-update for one marketplace across a Claude Code fleet. It takes `true` or `false`:

```json
{
  "extraKnownMarketplaces": {
    "your-marketplace": {
      "source": { "source": "github", "repo": "your-org/your-marketplace" },
      "autoUpdate": true
    }
  }
}
```

Once the managed entry sets it, Claude Code refuses the user's `/plugin` toggle with an error that starts `Auto-update for '<name>' is set by`. When the field is left unset, the user's toggle persists.